The webmaster of a regional bookstore has been asked to let shoppers show their screen activity to store staff when an order goes wrong. He handles only the public website, and he needs to know which half of the system is his and how the code gets onto his pages.

His half is the customer role of the Zoom Cobrowse SDK. The `zoom-cobrowse-sdk` skill in the Zoom plugin for Claude defines the customer as the user who shares their browser session, identified by `role_type` 1. This role is integrated into the website itself, through either CDN or npm, and it requires a JWT for authentication. In the typical production flow the customer starts first: the backend creates or records the session and returns a customer JWT, and then the customer SDK starts and receives a PIN.